The AWS Serverless Deployment skill is one of three skills in AWS Serverless, a plugin in the Claude plugin marketplace. It has four responsibilities: generating infrastructure as code, validating SAM templates, running container-based local testing, and handling production deployment workflows. The listing offers "Deploy my serverless app using SAM" as a prompt to try with the plugin.